`allowed_hosts` matters for MCP servers when a Claude Managed Agents (beta) session uses a `limited` environment. If the agent declares an MCP server, such as GitHub's, whose host is absent from the list, session creation fails with a 400 error. Setting `allow_mcp_servers` to `true` in the environment's networking disables the check. SDK spellings vary:

| Setting | Java | PHP | C# | Go |
| --- | --- | --- | --- | --- |
| `allowed_hosts` | `allowedHosts` | `allowedHosts` | `AllowedHosts` | `AllowedHosts` |
| `allow_mcp_servers` | `allowMcpServers` | `allowMCPServers` | `AllowMcpServers` | `AllowMCPServers` |